**No MCP-specific field for binding a response to its issuer**

Existing tooling and expertise, security that deployments can clearly audit, and no custom security mechanism to maintain were the aims when the Model Context Protocol (MCP) needed to bind authorization responses to their issuer. New fields invented just for MCP were ruled out. The protocol instead adopted a value familiar from OpenID Connect and from validating JWT-based tokens: the `iss` parameter, as set out in SEP-2468 (2026-03-25).